**A team that writes everything in Rust**

A robotics company keeps its whole backend in Rust and wants tight control over how its diagnostics agent's commands are executed. The ready-made workers for self-hosted Claude Managed Agents (beta) are the `ant` CLI and SDK workers in Python, TypeScript and Go, and none gives the control that the team wants.

The team can implement its own worker by calling the Environments Work endpoints directly. It then takes on what the SDK workers do, including these duties:

- Acknowledge each work item.
- Send heartbeats.
- Download the agent's skills.
- Run only those tool calls that the session's permission policy allows.
- Return every result as a `user.tool_result` or `user.custom_tool_result` event.
- Stop the item at the end.

This list is not exhaustive, so the team should read the worker source in the Python, TypeScript or Go SDK as a reference.